The Anthropic account representative or the Anthropic sales team is the right contact in two situations involving HIPAA readiness on Claude Platform on AWS. One is an organization that doesn't meet the requirements for enabling it in the Claude Console. The other is a Console element that still hasn't shown up after the normal wait, which can run a day or more from acceptance of the private offer. That element is the **HIPAA compliance** card.